A seeding script that runs a second time against the same Claude Managed Agents memory store (public beta, text files persisted across sessions) gets a `409` for each path that already holds a memory. The error is `memory_path_conflict_error`, and it carries a `conflicting_memory_id`. This happens because the call that adds memories is addressed by path and creates only at an unoccupied one. That call is `client.beta.memory_stores.memories.create` in the Python SDK:

```python
client.beta.memory_stores.memories.create(
    store.id,
    path="/formatting_standards.md",
    content="All reports use GAAP formatting. Dates are ISO-8601...",
)
```